Hannah coordinates volunteers for a nonprofit and has asked a developer friend for a script that lists who attended last night's Zoom briefing. The friend needs the right URLs.

The Reports pattern in the Zoom plugin's guide "Retrieve Meeting Details and Subscribe to Events" uses three REST endpoints under `https://api.zoom.us/v2`, each called with a Bearer access token. `/meetings/{meetingId}` returns meeting metadata, `/past_meetings/{meetingId}` returns past meeting details, and `/report/meetings/{meetingId}/participants` returns the detailed participant report.

An attendance list calls for the third one, and the list is found in `response.data.participants`:

```javascript
async function getParticipantsList(meetingId) {
  const token = await getAccessToken();

  const response = await axios.get(
    `https://api.zoom.us/v2/report/meetings/${meetingId}/participants`,
    { headers: { 'Authorization': `Bearer ${token}` } }
  );

  return response.data.participants;
}
```

The sample makes its requests with `axios`, and this report is historical data, provided only after the meeting ends.